An engineer who maintains a support agent opens the history of one of the agent's memory documents. An older version is still listed, but its text is gone, and she suspects a storage bug.

The Claude Compliance API's activity feed can show whether the version was scrubbed on purpose. Redaction scrubs the stored content of one specific historical version of an agent memory document while keeping that version's existence in the history, which matches what she sees. The feed records each redaction under the activity type `platform_memory_version_redacted`, and the `activity_types[]` query parameter narrows the list to it:

```http
GET /v1/compliance/activities?activity_types[]=platform_memory_version_redacted
```

Deletion of a whole memory document is a different event, recorded as `platform_memory_deleted`. A page of results can hold fewer than `limit` activities while `has_more` is `true`, so she keeps paging until `has_more` is `false`.